Under compaction, the Claude API summarizes the earlier context of a conversation into a compaction block, and this summarizing happens server-side. It is the pattern to choose when a conversation will probably reach or go past the context window limit. One warning comes with it: how the application handles `response.content` is critical, so that part of the agent loop has to be correct when compaction is in use.